**Knowing which evaluation round has begun in Managed Agents**

An outcome in the Claude API's Managed Agents beta can be evaluated, revised, and evaluated again. A value of 1 for `iteration` therefore does not mean the first evaluation: counting is 0-indexed, so the first one is 0 and 1 comes after the first revision. The outcome under evaluation is identified by an ID starting with `outc_`, found in `outcome_id`. Both fields arrive on the event emitted as each cycle begins, `span.outcome_evaluation_start`.